**Q: I keep hearing about Mozilla and Claude Mythos Preview. How much did it actually turn up, and who decided what to fix?**

According to Anthropic's cybersecurity solutions page, Mozilla used Claude Mythos Preview to ship an additional 271 fixes in its April release, which followed the March 2026 fixes for vulnerabilities found by Claude Opus 4.6. That April total was more than 20 times Mozilla's monthly average. People kept the final say: in Mozilla's review process, the model expands what gets reviewed, and humans decide what gets patched. Bobby Holley, CTO of Firefox, said of the situation, "Defenders finally have a chance to win, decisively."